"Stream first, send second" is the ordering rule for a Claude Managed Agents (beta) client. A session's event stream delivers only the events that occur after it opens, so it has to be open by the time the `user.message` event is sent. In the TypeScript SDK, that means awaiting `client.beta.sessions.events.stream` before calling `client.beta.sessions.events.send`:

```typescript
const stream = await client.beta.sessions.events.stream(session.id);
await client.beta.sessions.events.send(session.id, {
  events: [{ type: "user.message", content: [{ type: "text", text: "Review the auth module" }] }],
});

for await (const event of stream) {
  console.log(event.type);
}
```